A platform lead, Haruto, keeps one shared template for stop timeouts across his services. He has already worked out that the processes executing Claude's coding sessions on company hardware need about 80 seconds to shut down, and he plans to paste the same figure onto every related process.

That shortcut misses a distinction in Claude Code self-hosted environments, which are in public beta on Team and Enterprise plans. The shutdown timings he measured belong to runners, the processes that run cloud sessions. They include the startup line `This runner needs up to 80s` and the sum of runner flags behind it. They don't apply to the process started with this command:

```bash
claude self-hosted-runner orchestrator
```

The orchestrator has its own timings. Haruto sizes them separately, through `--shutdown-drain-sec` and the orchestrator's own stop timeout, which is how long its supervisor waits before killing it.